**Q: I'm reading through the email-agent demo in the anthropics/claude-agent-sdk-demos repository and keep seeing "Actions." What are they?**

In the Claude Agent SDK email-agent demo, version 2 of the Actions Specification defines an Action as a highly specific, executable operation that the user triggers with one click in the chat interface. Actions are personalized to the person using the agent. They reflect that user's actual workflow, the vendors and customers they deal with, and their business processes. A user who bills ACME Corp might see "Send payment reminder to ACME Corp for Invoice #2024-001 (15 days overdue)", while someone who triages incoming defects might see "Forward bug reports to engineering team with priority assessment". Either one runs with a single click.